# Briefing: The Evaluations Endpoints of the Zoom Quality Management API

Evaluations is one of the two tags, or operation groups, in the Zoom Quality Management API inventory kept in `quality-management.md`. That file belongs to the rest-api skill of the Zoom plugin in Anthropic's knowledge-work-plugins repository. The tag has three operations:

```
GET /qm/automated_evaluations         ListAutomatedEvaluations
GET /qm/evaluation                    Listevaluations
GET /qm/evaluation/{evaluationId}     EvaluationDetail
```

The first operation lists automated evaluations. The second lists evaluations. The third views the detail of one evaluation, identified by `{evaluationId}` in the path.

Spelling varies among these names, so they need to be copied exactly. The path for automated evaluations is plural and contains an underscore: `/qm/automated_evaluations`. By contrast, the list and detail paths for evaluations both use the singular form, `/qm/evaluation` and `/qm/evaluation/{evaluationId}`.

Capitalization in the operation IDs, the names assigned to each operation, also differs. `ListAutomatedEvaluations` and `EvaluationDetail` capitalize every word, while `Listevaluations` has a lowercase "e" after "List". A similar form appears under the Interactions tag, where `Addinteraction` has a lowercase "i" after "Add".

Every Evaluations operation in the inventory is a GET request. The single non-GET operation among the six that the Zoom plugin's reference lists is `POST /qm/interactions`, which adds an interaction and sits under the Interactions tag.